While Claude is still working through tool calls in a Messages API turn, the thinking setting should stay as it was when the turn began. The right moment to switch up-front reasoning off or on is the gap between one turn and the next. The field that this applies to is `thinking.type`. Even a correctly timed switch has side effects: cached messages miss, and thinking blocks kept from earlier turns go on being billed as input.